Approval status, the eligibility list and the storage are the three things a platform watches to keep Enterprise Frontier Safeguards (EFS) working on Amazon Bedrock. It tracks each end customer's approval status. It checks new end customers against Anthropic's newest eligibility list. And if a key or bucket becomes unavailable, it restores access within 24 hours, because past that point the end customers who use that bucket and key can lose access to the models that EFS covers.